Capitec screens every code commit with Claude before a senior engineer sees it. Claude sends back at least half of those commits because they miss the South African bank's quality bar. According to the Claude customer case study on Capitec, the screening responds to growth in volume, with commits and pull requests up roughly tenfold.